A missing review comment on a pull request may be expected behavior. Closed pull requests are skipped, as are drafts, trivial or automated ones, and those that have been reviewed already. It is also possible that the review took place and nothing scored at least 80 out of 100 for confidence, so there was no need to comment. These are the causes that the README of the Code Review Plugin, in Anthropic's claude-plugins-official repository, says to check when `/code-review` runs but no comment appears.